**Renaming a memory and rewriting it in one request**

Sometimes an entry has both the wrong name and stale wording. Claude Managed Agents memory stores, a beta feature that preserves agent knowledge between sessions, can fix both at once, because a rename is just a new `path` value and fresh text is just a new `content` value. Either field may also be sent alone. The operation is update, `POST /v1/memory_stores/{memory_store_id}/memories/{memory_id}`, and it finds the memory by ID. A Python version, using a memory `mem` in the store `store`:

```python
client.beta.memory_stores.memories.update(
    mem.id,
    memory_store_id=store.id,
    path="/preferences/indentation.md",
    content="Always use 2-space indentation.",
)
```